**Q: As soon as I include the Zoom participants controller header on Windows, the compiler complains about 'GetAudioJoinType' being an unknown override specifier. What's actually missing?**

The `AudioType` enum is missing. In the Zoom Windows SDK, `meeting_participants_ctrl_interface.h` uses `AudioType` at line 139 but doesn't include `meeting_audio_interface.h`, the header where the enum is defined. The build-errors guide in the Zoom plugin for Claude says the problem appears when you include this header:

```cpp
#include <meeting_service_components/meeting_participants_ctrl_interface.h>
```

The errors it produces are:

```
Error C3646: 'GetAudioJoinType': unknown override specifier
Error C2059: syntax error: ')'
```

Including `meeting_audio_interface.h` ahead of the participants header is the guide's fix. It lists the same two messages among the symptoms of a missing `<cstdint>` as well.